**Q: Where do I find the value that `.appAttest(clientID:)` wants? I tried my bundle ID, thinking that was it.**

The bundle ID isn't the right value. The parameter takes the client ID of your app integration, the registration of your iOS or macOS app that you create in the Claude Console so it can call the Claude API with App Attest. Bundle IDs are entered when you create the integration. Once it exists, open its **Overview** tab and copy the client ID, which starts with `clid_`. Pass that in your Swift code:

```swift
.appAttest(clientID: "clid_...")
```

This configuration belongs to the Claude for Foundation Models Swift package, which is in beta (OS 27 betas required), so its APIs might change.